**Q: I'm writing the prompt for a Claude support chatbot in Python and it's turning into one giant string. Is there a saner way to organize the product info?**

Give each product its own string constant. Anthropic's Acme Insurance example, a customer support agent built on the Claude API, keeps them in `config.py`: `STATIC_CAR_INSURANCE` describes standard auto coverage and `STATIC_ELECTRIC_CAR_INSURANCE` describes electric vehicle coverage. A shortened version:

```python
STATIC_CAR_INSURANCE = """
<static_context>
Car Insurance Coverage:
...
</static_context>
"""

STATIC_ELECTRIC_CAR_INSURANCE = """
<static_context>
Electric Car Insurance:
...
</static_context>
"""
```

Anthropic advises splitting a complex prompt into subsections and writing them one by one. Debugging also gets easier, because you can adjust a single piece quickly. The constants are joined into one prompt string afterward.